**Q: I have token logs from a few hundred unbudgeted Claude agent runs. How do I turn them into a task budget, and can I tune it while a task is running?**

Those logs are the right input. Compute total token spend per task from the runs that had no budget, take the 99th percentile, and start there. Then test higher or lower values on your eval.

Do the tuning between tasks, never inside one. Set the budget once, on the first request of a task, and leave it alone, because changing it mid-task invalidates the prompt cache.

The budget is something Claude sees and paces itself against, not an enforced stop, so check adherence on your workload. Task budgets on the Claude API are in beta and unavailable on some current models.